An object schema with two `number` properties, `"required": ["a", "b"]` and `"additionalProperties": false` is what the class below turns into under the beta tool runner in the Claude API's Java SDK, the helper that runs tools when Claude calls them. The `double` fields supply the JSON type `number`, and the tool is named `calculate_sum`. The SDK also adds `"strict": true` beside `input_schema`, which makes the result a strict tool (strict tool use).

```java
@JsonClassDescription("Add two numbers together")
static class CalculateSum {
    @JsonPropertyDescription("First number")
    public double a;

    @JsonPropertyDescription("Second number")
    public double b;
}
```